**Returning `retry` after a denial in Claude Code**

Once Claude Code has denied an action, there is nothing left for a hook to block, so a prompt hook answering `ok: false` changes nothing at that stage. A hook can still supply one value, `hookSpecificOutput.retry`, and no other output is read. Neither a prompt hook nor an agent hook is able to produce it, which makes a command hook the type to choose. The event that behaves this way is `PermissionDenied`.